# Briefing: recording raw media with the Zoom Meeting SDK on Windows

This briefing is for developers of recording apps. It follows the Meeting SDK Windows reference in the Zoom plugin from Anthropic's knowledge-work-plugins repository.

**Joining.** Invalid join parameters make `Join` return `SDKERR_INVALID_PARAMETER`. Verify a correct `UINT64` meeting number, a valid password and a non-empty `userName`. For correct `wchar_t*` conversion, keep the text in a `std::wstring` and pass `userName.c_str()`.

**Permission.** An app without recording permission cannot start raw recording. It may wait until the host grants permission, call `RequestLocalRecordingPrivilege()`, set `params.app_privilege_token = recording_token.c_str()` in the JoinParam, or join as host with `onBehalfToken`.

**Audio.** `AudioRawData` returns its `char*` buffer from `GetBuffer()`. The channel count comes from `GetChannelNum()`, the rate in Hz from `GetSampleRate()`, and the byte length from `GetBufferLen()`, each as `uint32_t`.

**Video files.** Corrupted YUV playback results from mixed resolutions or incorrect parameters. Look for resolution changes in the console output, start a new file at each change, and give ffmpeg the actual resolution:

```cmd
ffmpeg -video_size 1280x720 -pixel_format yuv420p -f rawvideo -i output.yuv output.mp4
```

**Error codes.** Besides `SDKERR_INVALID_PARAMETER`, the reference lists eleven `SDKError` values:

- `SDKERR_SUCCESS`: success
- `SDKERR_UNINITIALIZE`: SDK not initialized
- `SDKERR_UNAUTHENTICATION`: not authenticated
- `SDKERR_NO_PERMISSION`: no permission
- `SDKERR_NO_AUDIODEVICE_ISFOUND`: no audio device
- `SDKERR_NO_VIDEODEVICE_ISFOUND`: no video device
- `SDKERR_INTERNAL_ERROR`: internal error
- `SDKERR_SERVICE_FAILED`: service failed
- `SDKERR_MEMORY_FAILED`: memory allocation failed
- `SDKERR_TOO_FREQUENT_CALL`: API called too frequently
- `SDKERR_WRONG_USAGE`: wrong API usage